A team running a recipe-planning assistant on the Claude API sends nearly the same long instructions with every call, yet its input bill never drops. They enabled prompt caching, which reuses an already processed prompt prefix up to a `cache_control` marker called a breakpoint, and nothing raises an error.

The likely cause is a silent invalidator: a code pattern that alters the bytes of the prefix between requests. Caching matches on exact bytes, so a small difference produces a miss. The team should search all code that feeds the prefix for timestamps, random IDs, unsorted serialization, per-user values and conditional sections.

Each finding has three possible fixes. The dynamic piece can move after the last `cache_control` breakpoint, it can be made deterministic so it renders identically every time, or it can be deleted when the prompt doesn't need it.